**Field guide: where schemas and results go in the Claude Messages API**

JSON travels in both directions during structured work, and each piece has one correct location.

**A schema for Claude's reply belongs in `output_config.format`.** This feature is called structured outputs. The format object has type `json_schema` and wraps the schema:

```json
"output_config": {
  "format": {
    "type": "json_schema",
    "schema": {
      "type": "object",
      "properties": { "city": { "type": "string" } },
      "required": ["city"],
      "additionalProperties": false
    }
  }
}
```

**The resulting JSON is found in the last `text` block.** That holds when `stop_reason` is `end_turn`. Under a different stop reason, treat the output as untrustworthy, because the JSON may be partial or may not be there at all.

**A request to run a client tool arrives in a `tool_use` block.** A client tool is one that your code executes. The response's `stop_reason` is `tool_use`, and there can be more than one block. Read `name` to learn which tool to run, `input` for its arguments, and `id` for the block's unique identifier.

**The tool's output goes back under the `user` role.** It is a `tool_result` block, and its `tool_use_id` copies the `id` from the call:

```json
{
  "role": "user",
  "content": [
    {
      "type": "tool_result",
      "tool_use_id": "toolu_01A09q90qw90lq917835lq9",
      "content": "15 degrees"
    }
  ]
}
```

This message follows an `assistant` message that repeats the earlier response's `content` unchanged. Note the differing key names: the call has `id`, and the result has `tool_use_id`.